One event always stops a C# loop over a Claude Managed Agents (beta) stream, one stops it conditionally, and one never does. Termination, delivered as `BetaManagedAgentsSessionStatusTerminatedEvent`, is unconditional. Going idle, delivered as `BetaManagedAgentsSessionStatusIdleEvent`, counts as an exit unless the stop reason's value is a `BetaManagedAgentsSessionRequiresAction`. An error, delivered as `BetaManagedAgentsSessionErrorEvent`, only deserves a log line with its raw type: if the session abandons the work, an idle or terminated event comes next and ends the loop.

```csharp
await foreach (var e in stream.Enumerate())
{
    if (e.Value is BetaManagedAgentsSessionErrorEvent error)
        Console.Error.WriteLine(error.Error.Type.Raw());
    else if (e.Value is BetaManagedAgentsSessionStatusTerminatedEvent)
        break;
    else if (e.Value is BetaManagedAgentsSessionStatusIdleEvent idle
             && idle.StopReason.Value is not BetaManagedAgentsSessionRequiresAction)
        break;
}
```